Java code that already chains `.model()`, `.maxTokens()`, `.addUserMessage()` and `.addTool()` for a Claude call can keep those method calls when it moves to the Message Batches API. The thing that changes is the type being built. A batch request's `params(...)` method won't take a `MessageCreateParams`, so the chain has to start from `BatchCreateParams.Request.Params.builder()` in the Anthropic Java SDK.

```java
BatchCreateParams.Request.Params params = BatchCreateParams.Request.Params.builder()
    .model("claude-opus-5-6")
    .maxTokens(16000L)
    .addUserMessage("Translate this paragraph into French")
    .build();
```